Six times the output tokens of a two-line answer, and 2.8 times the cost of a one-line answer: those were the results for the longest of three final-answer formats Anthropic tried on a 20-issue triage job. The model was Claude Sonnet 5, prompt caching was on, and no response reached its `max_tokens` cap. The expensive format was a memo with six headed sections, sent with the added instruction "Be thorough and explicit."